**Picking a source type by where a Claude Code marketplace is hosted**

Hosting location determines how an `extraKnownMarketplaces` entry in Claude Code describes its plugin catalog. For a repository on GitLab or an internal git server, the entry supplies a `url` and uses the type `git`. For a `marketplace.json` file hosted at an address, the type is `url`. For a GitHub repository, the entry gives a `repo` value like `your-org/your-marketplace` with the type `github`. These three are among several source types that Claude Code supports.